A recipe app sends Claude small bulk jobs at scattered times, each carrying the same lengthy nutrition reference. The prompts match exactly and the reference is marked for reuse, yet after quiet stretches the savings fade.

Timing is a likely cause. The jobs run on the Message Batches API, which handles Messages requests asynchronously, and the reference uses prompt caching through `"cache_control": {"type": "ephemeral"}`. Prompt caching lets requests reuse shared content, but cache entries expire after a 5-minute lifetime. A long idle gap lets the stored reference lapse before more requests arrive.

The remedy is a steady stream of requests, which keeps entries from expiring. The developer can reschedule the recipes so that they flow continuously instead of in widely spaced bursts. This raises the likelihood of hits without guaranteeing them, because batch requests run asynchronously and concurrently and their cache hits are best-effort.